**Q: I'm a solo litigator. My understanding is that Claude's Litigation Legal plugin works for a practice like mine and not only for firms. Correct?**

Correct. Anthropic says that the Litigation Legal plugin for Claude adapts to in-house, firm associate, or solo practice. Its coverage spans ten kinds of work: matter intake, portfolio tracking, legal holds, demand letters, subpoena triage, chronologies, deposition preparation ("depo prep"), privilege logs, claim charts, and brief drafting. Litigation Legal is one of the plugins in Anthropic's Claude for the legal industry guide, each of which is an installable package aligned to a specific practice area.